Copies of an MCP App widget in a Claude conversation can talk to each other: a message posted on a `BroadcastChannel` in one copy reaches all other instances from the same connector in that conversation. A fixed `ui.domain` can make the reach wider than this. The channel works because the iframe sandbox has `allow-same-origin` and because Claude gives every widget iframe of one connector a shared sandbox origin on `*.claudemcpcontent.com`.